**Default handling of donor, client and health data on Claude Team and Enterprise**

Claude Team and Claude Enterprise treat donor, client and health data entered into an organization's account the same way by default: it isn't used for training. Visibility is limited to the staff it's shared with and to admins through a few routes, one being the organization-wide data export that the Primary Owner (the single top role in each organization) can run. These defaults don't shift legal duties. Complying with the laws that apply to the data remains the organization's job, as covered in the Commercial Terms and the Data Processing Addendum.